Claude auto-connect, the feature that connects members to supported apps on first use, needs two admins for setup: one in Claude and one in the connected app. Some connectors offer express admin setup, which takes one approval on the connected app's screen. That express path applies only on some connectors, so it is not the setup for every supported app.